To make answering easier for the user, requirement questions for a new Claude Agent SDK project are posed singly, each one held back until the previous answer arrives. Language comes first (TypeScript or Python), the project name second, the type of agent third, the starting point fourth and the choice of tooling fifth, with anything already passed in as an argument left out. Claude receives these interview rules from the `/new-sdk-app` slash command in the agent-sdk-dev plugin.